Thousands of straightforward support tickets, or data extraction from forms, can be handled just as well by a lighter and faster model, and for a fraction of the cost. Complex financial analysis and multi-agent coding frameworks are different, and a team working on them will want the most capable model it can get. Both cases illustrate how Anthropic's guide "Building effective AI agents" frames the choice of a model for an agent: capabilities, speed and cost have to be weighed together.